**Can one webhook cover "the agent needs something from me" in Claude Managed Agents? I'd rather not hold an SSE stream open.**

Subscribe your endpoint to `session.status_idled`. It fires when the agent is awaiting input, which can be a tool approval, a custom tool result or the next message. The same event also fires when the session has paused at its session budget, so an idle notification does not always mean that a reply is wanted.

One gap matters if you use async tools: the webhook might not fire for a call that waits on you, so it cannot be your only signal in that setup.

In the Python SDK, after `client.beta.webhooks.unwrap()` has verified the delivery and returned `event`:

```python
data = event.data
if data.type == "session.status_idled":
    session = client.beta.sessions.retrieve(data.session_id)
    notify_user(session)  # your own function
```